**Q: I've been pairing my input list with the Claude Message Batch results by position: first line goes with first request, and so on. That's safe, right?**

That isn't safe. The Claude API doesn't guarantee that Message Batch results come back in the order you submitted the requests, so line 1 of the results file may belong to any request in the batch. Pairing by position can attach an answer to the wrong input. Match on `custom_id` instead, the ID you gave each request, which appears on every result line. A Python dictionary keyed by that field does the job:

```python
import json

results = {}
with open("results.jsonl") as f:
    for line in f:
        item = json.loads(line)
        results[item["custom_id"]] = item["result"]
```